A conditional promise that a business owner makes at approval time needs to be findable later, but it is not added to the email going to the customer. The place for it is the HubSpot notes. In a fictional case, the owner agrees to cover a mixer repair if the manufacturer warranty claim fails, and that offer is logged on the contact while the reply goes out without it. Anthropic's Small Business plugin shows this handling in the ticket-deflector skill's example `deny-refund-request.md`.